In a C# app for a coffee roaster, a helper makes a copy of the Claude client for the job that writes bag labels. The helper returns a freshly created options object. A reviewer worries that the copy will lose its login, its custom address and its added headers, and suggests copying all three across by hand.

C# SDK v13 makes that unnecessary. When the modifier given to `WithOptions` passes no credential, the copy keeps the original client's credential, its `BaseUrl` and its `ExtraHeaders`. This holds even if the modifier returns new `ClientOptions` instead of adjusting the existing ones.

The condition is that no credential is passed. If the modifier sets one (`ApiKey`, `AuthToken` or `ClientOptions.Credentials`), it replaces the client's credential, whichever kind that was.